**Adapting the reinstall to each environment**

Every environment of self-hosted Claude Managed Agents has its own namespace, Helm release, values files, and `--set` options, and recovery after GKE drops `v1alpha1` must use them, including the release name in the label selector. This variant is for Helm 4 users whose first install used the release archive's Kustomize overlay; anyone else omits `--server-side=false`:

```bash
kubectl -n cma delete sandboxtemplates,sandboxwarmpools --all
kubectl -n cma delete secret -l owner=helm,name=cma
helm install cma kubernetes/chart --namespace cma -f cma-values.yaml --wait --server-side=false
kubectl -n cma rollout restart deployment
```

Run from the top directory of the archive for the server's release, these four commands make up the sandbox chart reinstall.